**I'm new to tau2 and following the "Picking the Right Model" workshop. Could you show me the underlying command that gets run for each configuration being compared?**

The τ-bench setup guide for Anthropic's workshop calls it the workshop run, and the sweep wraps this command:

```bash
tau2 run \
  --domain airline \
  --agent-llm anthropic/<MODEL_UNDER_TEST> \
  --user-llm anthropic/claude-haiku-4-5 \
  --num-tasks 20 \
  --num-trials 1
```

It runs 20 tasks from the `airline` domain with one trial. The placeholder `<MODEL_UNDER_TEST>` stands for the model being evaluated as the agent, while `anthropic/claude-haiku-4-5` plays the simulated user. Model names carry the `anthropic/` prefix because τ²-bench routes its model calls through LiteLLM. According to the guide, a 20-task airline slice takes roughly 5-10 minutes per model.